The `description` field of `registerTool` must be provided explicitly in v1 of the MCP (Model Context Protocol) TypeScript SDK. Anthropic's mcp-builder Node/TypeScript guide, meant for projects already on v1, warns that JSDoc comments are not automatically extracted. The text explaining a tool therefore has to be written as a string in the config object passed as the second argument, as in this config from the guide:

```typescript
{
  title: "Tool Display Name",
  description: "What the tool does",
  inputSchema: { param: z.string() },
  outputSchema: { result: z.string() }
}
```